Version 4.29.0 or later of Claude Desktop and 10 GB of free disk space are what to line up before copying chats and projects out of the Claude for Government web app. If you update the app yourself, restart it afterward; your IT administrator can also handle the update on request. Both are prerequisites for running the Claude for Government Web import in Claude Desktop.